Where the draft and playbook are stored decides which connector a contract review in Claude Cowork needs, since users connect each tool individually and stay in control of its permissions and access. If the counterparty draft and playbook sit in an Ironclad workflow, the Ironclad connector pulls them, and the clause table and redline land in the working folder. If they are kept in a NetDocuments matter workspace, the NetDocuments connector reads them there, and the clause table goes to the working folder.